**Q: Storage on our Kubernetes cluster has been climbing ever since we added an hourly scheduled agent to self-hosted Claude Managed Agents. Aren't finished runs cleaned up automatically?**

No. A scheduled deployment starts a new session for every run, and the self-hosted server doesn't archive the sessions of finished runs. On Kubernetes, each of those sessions keeps a 10 GiB volume unless you change `sandbox.workspace.size`.

That explains the growth you see. An hourly schedule runs 24 times a day, so at 10 GiB per volume it adds 240 GiB daily, and this continues until you free the sessions' volumes. You have two things to act on: free the volumes of finished sessions, and change `sandbox.workspace.size` if you want each session to keep a volume of a different size.